Claude Sonnet 5.5 is described by Anthropic as a "high-performance model for coding and agents." Anthropic lists it for everyday coding and developer loops, and for customer-facing agents and multi-tool workflows at scale. On the Claude Platform it is priced at $2 / MTok (per million tokens) for input and $10 / MTok for output. Prompt caching with a 5-minute TTL (time to live) costs $0.10 / MTok for reads and $2.50 / MTok for writes.